One gap in Claude Tag read-only mode is channel rules, which the mode doesn't cover. A channel rule applies a Claude Tag Bundle in many channels at once. So although the mode refuses attaching most Bundles to a channel by hand, a person who sets a channel rule can still give Claude a Bundle's access in a channel. The Claude Tag API is in beta and available only to Claude Enterprise organizations.